Two assurances appear under the heading "Safe and secure" in an Anthropic announcement from July 10, 2024. One concerns data location: customers' proprietary training data stays inside their AWS environment. The other concerns behavior: Anthropic claims that the Claude 3 model family's low risk of harmful outputs is preserved by its technique. Both apply to fine-tuning Claude 3 Haiku in Amazon Bedrock.